Idle cleanup and upgrade-time volume deletion are separate in self-hosted Claude Managed Agents on Docker Compose. Idle cleanup removes `/workspace` files from sessions that have been idle for a set time, and you turn it off during a rollback. The upgrade that follows the rollback still deletes the volumes of archived sessions, deleted sessions, and sessions lost in a restore, even with cleanup off. Copy those volumes before you upgrade.